**The Claude Code permission prompts are driving me mad. Is turning permissions off the only real fix?**

No, and there is a recommended alternative to skipping permissions entirely. Run `/permissions` to pre-allow the common, safe commands you approve all day. You get fewer prompts and still keep an auditable allowlist, a record of what has been allowed.

Full wildcard syntax is supported, so one rule can cover many cases:

```
"Bash(bun run *)"
"Edit(/docs/**)"
```

Check the rules into your team's `.claude/settings.json` so that everyone working in the repository shares the same pre-approved list.